**MCP Inspector version 1: which tabs appear after connecting?**

I'm comparing my setup with screenshots of the older inspector. How did it show a successful connection, and is it only for tools?

**Answer:** In version 1 of the MCP Inspector, which the Python MCP SDK provides for testing MCP servers in a browser, the status reads Connected once the server is connected. A navigation bar then offers six tabs: Resources, Prompts, Tools, Ping, Sampling and Roots, so it covers more than tools. The Tools tab is where you select a tool and test it. This list describes version 1. The `mcp dev` command now starts version 2, which needs Node.js 22.19 or later and connects through a switch on the server's card.